**Our hand-kept spreadsheet of Claude models and thinking modes keeps going stale. Is there an API for this?**

Yes. The Models API reports it in `capabilities.thinking.types`, which tells your code which `thinking` types a given Claude model supports.

Read each key by itself and don't infer one from another. Claude Mythos Preview shows why: it accepts `"adaptive"` and `"enabled"` yet returns a 400 error for `"disabled"`, while Claude Opus 4.5 accepts `"enabled"` and `"disabled"` but rejects `"adaptive"`.

Keep your error handling too, since a supported type can still be rejected for another reason, such as the effort level set at `output_config.effort`. Claude Haiku 5.5, for example, accepts `"disabled"` at `low`, `medium`, and `high` effort and returns a 400 error at `xhigh` or `max`.